A data scientist is leaving for a month of field work the morning after her manager, an Admin, invites her to their Claude Console organization. She sees the invite in her inbox and decides to deal with it when she gets back.

Waiting that long would be a mistake, because Claude Console invitations expire. A newly invited member has three weeks to accept the invitation via email, and a month away runs past that window. She should accept the emailed invite before she leaves. For Admins, the same limit affects timing: an invitation sent from the Members page (platform.claude.com/settings/members) more than three weeks before a new hire can act on it will expire first. An Admin planning ahead should click "Send Invites" within three weeks of when the person will be able to accept.